**Q: What is Shopify Sidekick, and what AI does it run on?**

Sidekick is an AI-enabled commerce assistant that Shopify built for the merchants on its platform. According to Anthropic's customer case study on Shopify, Sidekick uses Anthropic's Claude on Google Cloud, and the case study names Claude Sonnet 4.5 as the model in use at the time. Shopify made Sidekick so that merchants of all sizes could get more done faster. The assistant draws on comprehensive Shopify knowledge, context and data to personalize its support across a wide range of tasks. Merchants interact with it by talking to it: the case study describes conversational AI with advanced reasoning capabilities that brings expert-level commercial guidance.